Sharing a `/code-review` test set with teammates takes one Git commit of the folder that holds it. Before the set reaches that folder, you review the past pull requests that Claude found, verifying that each one is the origin of its bug and is described correctly, and you then ask Claude to save them. With the public beta `/eval-builder` command in Claude Code, the folder is:

```text
.claude/code-review/eval/
```